**Where do the agent's shell commands execute?**

*When my agent uses `bash` on a self-hosted Claude Managed Agents server, is my client script supposed to run the command and send back the output?*

No, that isn't your script's job. Built-in tools, `bash` among them, execute on a worker that serves the session's environment. You pick that environment through `environment_id` when you create the session, for example the ID of `compose-sandbox` on the quickstart stack or of `default` with the Helm charts.

Custom tools work differently: only your code can answer a custom tool call. For a built-in `bash` call, a worker takes the call and returns the result, and the session normally continues without pausing.